A quality engineer reviewing a quote notices that the new part was modelled from an older housing. She asks whether the older part's tolerances might have slipped onto the estimate.

The rfq-to-quote skill in the Claude for Manufacturing plugin rules this out for Path B, the route that adapts a different part's model on file. Every feature and tolerance on the estimate is read from the customer's drawing and cites the view and zone it came from. Nothing is carried over from the prior part's drawing.

The rest of the estimate follows C2, the normal build from a drawing, exactly. Path B repeats steps 3, 4 and 8 to 10 of that build: stock, datums, setups and operations, questions for the estimator, and cost-down ideas. The engineer can therefore check each tolerance against the cited view and zone on the customer's drawing.